Keeping up with company news can mean hours of catching up across separate channels and platforms. Someone who would rather spend minutes on curated reading can connect their company tools to Claude and ask for a company newsletter. Claude then does the reading across those channels, picks out what is important to that reader, and delivers the news synthesized into a single digest styled like a publication.